**How much faster does Augment Code claim developers get up to speed?**

From weeks to 1-2 days. That is the developer onboarding figure in Anthropic's case study on Augment Code, a company whose software development tools use Claude on Google Cloud. Onboarding here is the time a developer needs to learn the work, and the case study lists the reduction as one of Augment's two headline results. Guy Gur-Ari, Chief Scientist at Augment, put it this way: “Tasks that would take weeks for a developer to learn can now be completed in a day or two.”